**Q: When Claude Code renamed its MCP server scopes early on, "global" became "local", correct?**

No, "global" became "user". Claude Code 0.2.49 renamed both of the previous MCP server scopes. The scope that had been called "project" was renamed "local", and the scope that had been called "global" was renamed "user".

| Name before 0.2.49 | Name from 0.2.49 |
|---|---|
| "project" | "local" |
| "global" | "user" |

The word "project" returned in Claude Code 0.2.50 as the name of a new scope, one that let users add MCP servers to .mcp.json files and commit them to their repository.